# Decision guide: should you take "Discernment for user experience"?

"Discernment for user experience" is Lesson 7 of "AI Fluency for Builders" on Claude Academy, and it runs 15 minutes. Its subjects are the user experience (UX) principles that count most in work with AI, the failure of "make it look good" as an instruction, and the distance between feedback for a colleague and a description AI can execute. Match your situation to the cases below.

**You build quickly with AI and want your product to stand out.** The lesson addresses this directly. It holds that experience is the differentiator once implementation is fast, which makes design literacy a core skill for builders.

**You are unsure what to put in a request for an interface.** One learning goal is applying hierarchy, user flows, accessibility and feedback patterns when you specify what AI should build.

**You can see what is wrong with a design but struggle to get AI to fix it.** The lesson teaches that a good critique is one artifact and an actionable AI description is another. You learn to translate between the two and to give feedback specific enough to act on.

**You have to balance shipping fast against refining the result.** Another goal is making tradeoffs among speed, polish and user needs on purpose.

**You want hands-on practice.** The exercise is the Clinic Wait Time Project, Part 3. You write a design spec for your clinic app that sets out user flows, information hierarchy and interaction patterns, and you then rebuild the app with AI against it.